A music school wants lessons saved so students can rewatch them, with a pause during the mid-lesson break. Daniel, who maintains the school's Linux app, needs to know the right order of calls.

For the Zoom Video SDK for Linux, the singleton-hierarchy guide in the partner-built Zoom plugin (anthropics/knowledge-work-plugins) points to the Recording Helper (`IZoomVideoSDKRecordingHelper`), which controls cloud recording. The permission check comes first: Daniel starts recording only when `canStartRecording()` returns `ZoomVideoSDKErrors_Success`.

```cpp
IZoomVideoSDKRecordingHelper* rec = video_sdk_obj->getRecordingHelper();
ZoomVideoSDKErrors canRecord = rec->canStartRecording();
if (canRecord == ZoomVideoSDKErrors_Success) {
    rec->startCloudRecording();
}
```

Here `video_sdk_obj` is the SDK singleton. At the break he calls `pauseCloudRecording()`, afterwards `resumeCloudRecording()`, and at the end `stopCloudRecording()`. `isCloudRecording()` returns a boolean for the current state. To be told about recording status, he implements `onCloudRecordingStatus()` in the delegate, his event-callback object.